**Warning or unblocking another Claude Code session**

Suppose two Claude Code sessions work on related code, and one makes a change that breaks the other's work, or finds the answer the other is stuck waiting for. Claude can list your sessions and pass the warning or answer to the affected one, whether it runs locally, on a different machine or in the cloud. This capability is called cross-session messaging. It is available from Claude Code v2.1.224 on macOS and Linux (WSL 2 included) and from v2.1.234 on native Windows, subject to provider requirements.